A maintainer of her company's internal plugin loads a working copy with `--plugin-dir`, and finds it cannot register tools under the company plugin's name.

Claude Code's sec-default mod lets a plugin in the `user` tier, where a person's plugins run, keep such a name at `tool.register` exactly when its recorded id is one that managed `enabledPlugins` turn on. The id is `<name>@<marketplace>`, the settings key the loader resolved, never the plugin's manifest. Ids are compared as the engine compares them: NFC, then lower case. An id's name is everything before its last at-sign.

Her copy fails because a plugin loaded with `--plugin-dir` is always `<name>@inline` and never matches. A same-named plugin from another marketplace doesn't match either, nor one whose name only folds to the organization's, nor an id that policy lists only in `prependPlugins` or `appendPlugins`.